# Recoloring the Code tab: ask Claude or write the mod?

A mod is a Claude Code plugin with a manifest, a `hooks.json`, and a code file. One thing it can do is change the colors of the Code tab in the Claude Desktop app, and there are two ways to get such a mod.

**Before choosing.** Both routes need Claude Code v2.1.324 or later in the Code tab, so check that version first. Neither route affects Claude Code in the terminal, which keeps its own colors.

**Ask Claude if you would rather describe the look in words.** Start a local session in the Code tab and enter something like:

```text
make a mod that makes the app cream in light mode and dark brown in dark mode
```

Claude writes the files. Claude Code then asks questions about the mod's files and hot reloading, which you answer. The colors change when the mod loads, and later adjustments are a matter of telling Claude what to change.

**Write it yourself if you want to set the hex values in code.** This route relies on `makeColors`, a function that builds a theme from a few hex colors. Claude supplies it. For a mod named `paper`, enter this in a local Code tab session:

```text
copy make-colors.js and make-colors.d.ts from your plugin-authoring skill into ~/.claude/skills/paper/hooks/
```

Confirm that both files arrived. The finished mod in `~/.claude/skills/paper/` holds five files:

- `.claude-plugin/plugin.json`
- `hooks/hooks.json`
- `hooks/register.js`
- `hooks/make-colors.js`
- `hooks/make-colors.d.ts`

Mods under `~/.claude/skills/` load at the start of a session, so the hand-written colors show up in a new local session in the Code tab.